Five techniques are applied when Claude automatically reworks a developer's prompt in the Anthropic Console: adding a section for systematic thinking (chain-of-thought reasoning), formatting examples consistently (example standardization), adding reasoning to examples (example enrichment), clarifying the text (rewriting), and prefilling the Assistant message (prefill addition). Anthropic listed these in October 2024 as the methods of the prompt improver.